**Surely a Claude Managed Agents event stream replays whatever happened before I connected? I was going to send first and listen afterwards.**

It doesn't replay. A session's stream delivers only events that occur after it opens, so anything emitted between your `user.message` and the connection can be missed. The fix is the stream-first pattern: open the stream, then send the message. In the Ruby SDK:

```ruby
stream = client.beta.sessions.events.stream_events(session.id)

client.beta.sessions.events.send_(
  session.id,
  events: [{
    type: "user.message",
    content: [{type: "text", text: "Summarize the repo README"}]
  }]
)

stream.each { |event| puts event.type }
```

When you reconnect mid-session and need earlier events, open the stream, fetch the history with `client.beta.sessions.events.list(session.id)`, and skip live events whose IDs you have already seen.